Only firms and financial professionals that are appropriately licensed, registered, authorized or approved are the intended users of Anthropic's advisor plugin. Anthropic describes it as an AI-powered technology service that helps those professionals with research, analysis, information retrieval and issue identification, and with preparing drafts, summaries, presentations and other work product. These statements appear under the heading "For Financial Professional Use Only" in the disclosure for Claude for Financial Advisors.